# Code review: a script that attaches a file to a Managed Agents session

The submitted script calls the Claude API's beta Add Session Resource endpoint to give a Managed Agents session a receipt:

```bash
curl https://api.anthropic.com/v1/sessions/$SESSION_ID/resources \
    -H 'Content-Type: application/json' \
    -H "Authorization: Bearer $ANTHROPIC_API_KEY" \
    -d '{
          "file_id": "./receipt.pdf",
          "mount_path": "/uploads/receipt.pdf"
        }'
```

**Comment 1, on `file_id`.** This value is a local path, but the parameter expects the ID of a previously uploaded file, a string of at least 1 and at most 128 characters. Upload the receipt before this call and pass the resulting ID, which looks like `file_011CNha8iCJcU1wXNR6q4V8w`.

**Comment 2, on `type`.** The body omits a required parameter. Add `"type": "file"` next to `file_id`.

**Comment 3, on headers.** The endpoint accepts three optional headers: `anthropic-version` (a string), `anthropic-beta` (an array of AnthropicBeta values) and `anthropic-workspace-id` (a string). The script sends none of them. The reference request for api.anthropic.com includes the first two and leaves out the workspace header, so please match it.

**Comment 4, on `mount_path`.** No change is needed, since `/uploads/receipt.pdf` is a valid string for this optional parameter.

The revised script applies these comments:

```bash
curl https://api.anthropic.com/v1/sessions/$SESSION_ID/resources \
    -H 'Content-Type: application/json' \
    -H 'anthropic-version: 2026-10-21' \
    -H 'anthropic-beta: managed-agents-2026-04-01' \
    -H "Authorization: Bearer $ANTHROPIC_API_KEY" \
    -d '{
          "file_id": "file_011CNha8iCJcU1wXNR6q4V8w",
          "type": "file",
          "mount_path": "/uploads/receipt.pdf"
        }'
```